**Claude Console organizations and self-hosted access**

A Claude Console organization can already have access to self-hosted Claude Managed Agents. If you are a member of such an organization, sign in to the Claude Console at https://platform.claude.com and switch to that organization. When none of your organizations has access yet, the request goes to your Anthropic account team.